**`usage.fallback_credit`**

`usage.fallback_credit` in the beta Claude Messages API reports the outcome of a `fallback_credit_token` presented on the request. That token is an opaque code from a refusal that refunds the cache-miss cost of retrying on the fallback model. The field is present on every response to a non-batch request that carried the token, in either redemption mode (same body, or same body plus an appended `assistant` message), and it is absent otherwise. Batch items accept the token, ignore it, and carry no outcome object.